An eval row in a hillclimb report (claude-api skill, state schema v2) can carry more than its prompt and results. Input artifacts, such as a chart supplied with the prompt, appear above the first user turn in the transcript view when they are listed in `attachments`, an `Attachment[]`. Extra data of any shape goes in the `meta` object. Membership in a data split is marked by setting `split` to `"train"`, `"val"` or `"test"`. All three are optional fields of the `Example` type:

```json
{ "id": "c7", "prompt": "Describe the chart.", "split": "val",
  "meta": { "batch": 2 }, "attachments": [{ "ref": "chart.png" }], "results": {} }
```